**One definition, one place for the breakpoint**

Members of the computer use and browser use toolsets load as a single definition on the Claude API, so a cache breakpoint cannot be set inside an individual member's `configs` entry. To cache either toolset's definition, the breakpoint has to follow the whole toolset. The way to get that is to put the `cache_control` field on the toolset entry:

```json
"cache_control": { "type": "ephemeral" }
```

An `mcp_toolset` entry follows the same rule, with the marker on the entry and the API applying it to the final expanded tool.